An engineer building a travel-booking agent wants the model to begin without a reasoning phase at the start. His existing requests set thinking to `disabled`, and he is now moving the agent to Claude Sonnet 5.5.

On Claude Sonnet 5.5, the way to turn off up-front thinking is a different value. The request sends the type `between_tools` instead of `disabled`:

```
thinking: {"type": "between_tools"}
```

One condition applies: Anthropic gives this instruction for high effort or below. He therefore checks the effort level of his requests as well as the `thinking` field.

His migration has three steps. He sets the model to `claude-sonnet-5-5`, replaces `disabled` with `between_tools` in the `thinking` field, and confirms that effort is at high or below.